A freelance web developer hands pieces of each project to several helper agents and has noticed that even the simplest errands run on the most expensive configuration. She wants something that matches the setting to the size of the job.

Abo Fles (ابو فليس) is a plugin listed in the Claude marketplace on claude.com, and it addresses this problem. According to its listing, Abo Fles picks the right Claude model and effort for every subagent, meaning each helper agent that takes on part of a task. The purpose the listing gives is that cheap jobs stop running on expensive settings. The choice has two parts, model and effort, and it is made per subagent. To get the plugin, she would use the "Add to Claude" link on its marketplace page.